**Q: How does claude-for-legal's M&A contract review schema capture who covers whose losses, and who ends up owning the IP?**

Each question has its own `classify` column, with six fixed options, in the "M&A Diligence — Standard" schema of the corporate-legal plugin's tabular-review skill.

For indemnities, `indemnification` asks "Who indemnifies whom, and for what?" The answer is classified as none, mutual, target_indemnifies, counterparty_indemnifies, ip_only or third_party_claims_only.

For intellectual property, `ip_ownership` asks "Who owns intellectual property created or used under the agreement?" Its values are each_owns_own, target_owns_work_product, counterparty_owns_work_product, joint, license_only and silent.

In these option names, "target" means the company whose contracts the buyer is reviewing, and "counterparty" means the other party to the agreement.